Hana inherited a Claude apps gateway, the server configured by `gateway.yaml` that signs developers in and hands them Claude Code policies. It ran a release older than v2.1.232. A contractor mentioned receiving settings meant for one department only, and Hana found that department's policy had a blank domain and no group list.

Before v2.1.232, the gateway started even when matcher values were empty or malformed. A policy whose `email_domain` was empty and that had no `groups` list matched every authenticated user, which explains the contractor's settings. An empty entry in `admin_groups` could also grant admin access.

From v2.1.232, the gateway checks each policy's `match` block and the `admin_groups` list at boot and stops with an error naming the field. Hana's fix has two parts: write one bare domain such as `example.com` into `email_domain`, and remove any empty `admin_groups` entry, since an upgraded gateway will not start with either problem.